**I assume `getCallElement` in the Zoom plugin's phone example reshapes the response into renamed fields before returning it. Right?**

No, it returns the parsed JSON response as it arrives. In the Phone API Service Pattern example from the Zoom plugin in Anthropic's knowledge-work-plugins repository, `getCallElement(accessToken, callElementId)` places the call element ID in the URL path, fetches `https://api.zoom.us/v2/phone/call_element/${callElementId}`, checks the status and ends with `return res.json()`:

```javascript
export async function getCallElement(accessToken, callElementId) {
  const res = await fetch(`https://api.zoom.us/v2/phone/call_element/${callElementId}`, {
    headers: { Authorization: `Bearer ${accessToken}` },
  });
  if (!res.ok) throw new Error(`call_element failed: ${res.status}`);
  return res.json();
}
```

Field renaming happens only in the example's other function, `getCallHistory`, which maps its rows into a normalized shape.